**Q: New to this. Is there example data I can look at before building my own set for finetuning Claude on Bedrock?**

There is. The August 2024 Claude Cookbook tutorial on finetuning Claude 3 Haiku on Amazon Bedrock includes a sample "JSON Mode" dataset at `datasets/json_mode_dataset.jsonl`. Its purpose is to teach a model to respond to all questions with JSON.

The file is JSONL, meaning each line is a separate JSON object, so you read it line by line. This Python code loads the examples and prints the first one:

```python
import json

sample_dataset = []
dataset_path = "datasets/json_mode_dataset.jsonl"
with open(dataset_path) as f:
    for line in f:
        sample_dataset.append(json.loads(line))

print(json.dumps(sample_dataset[0], indent=2))
```

The tutorial goes on to upload this same file to Amazon S3 and use it as the training data for its finetuning job.